**Model switch and top-level `tools` edits**

A model switch, or an edit to the top-level `tools` list, leaves nothing of the Claude API prompt cache usable: the tools, system and messages caches are all invalidated. For tools, the edit can be an addition, a removal or a mere reordering of the same definitions. No other kind of change forces a full rebuild on every model. A `thinking` or `effort` change can also clear all three caches, but only on some models.